**Q: Read-only access to Zoom Digital Signage content items. Scope?**

Use `zoom_rooms:read:digital_signage_library_contents:admin`, or its other listed form, `zoom_rooms:read:digital_signage_library_contents:master`. The granular OAuth scopes reference in the Zoom plugin for Claude, kept in the anthropics/knowledge-work-plugins repository, assigns this scope to three Zoom Rooms endpoints: "List Digital Signage content items", "Get Digital Signage content item" and "Get Digital Signage content folder". Fetching a content folder therefore uses the same read scope as fetching the items. The content items of a playlist are a separate case, mapped to `zoom_rooms:read:digital_signage_library_playlists:admin` (or `:master`).